**Using a gcloud token to list external keys**

The output of `gcloud auth application-default print-access-token` serves as the bearer token when an organization's external key configs are requested through `claude.googleapis.com`. Shell substitution places the token in the `Authorization` header, and the `ANTHROPIC_GOOGLE_CLOUD_PROJECT` variable fills in the project segment of the URL.

```bash
curl https://claude.googleapis.com/v1/projects/$ANTHROPIC_GOOGLE_CLOUD_PROJECT/locations/global/claudeOrganization/invoke/v1/organizations/external_keys \
    -H 'anthropic-version: 2026-10-21' \
    -H "Authorization: Bearer $(gcloud auth application-default print-access-token)"
```

That request is the Google Cloud (Anthropic managed) version of the Claude API's List External Keys endpoint.